An accountant's bookkeeping helper is supposed to use a command-line program that serves ledger tools over Model Context Protocol (MCP). The developer has installed `@anthropic-ai/sdk` and searches it for a way to start the program and get a client.

In the Anthropic TypeScript SDK's MCP pattern, the connection is opened with another package, `@modelcontextprotocol/sdk`. The Anthropic helpers (beta, in `@anthropic-ai/sdk/helpers/beta/mcp`) convert what the MCP client returns into Claude API types. Setup takes three steps: build a transport, create a client, then connect.

```typescript
import { Client } from "@modelcontextprotocol/sdk/client/index.js";
import { StdioClientTransport } from "@modelcontextprotocol/sdk/client/stdio.js";

const transport = new StdioClientTransport({ command: "mcp-server", args: [] });
const mcpClient = new Client({ name: "my-client", version: "1.0.0" });
await mcpClient.connect(transport);
```

`command` names the local server to launch. After the awaited `connect`, the app goes on to call `getPrompt()`, `listTools()` or `readResource()`.